# Code review: a tool call rule for Inference hooks

This Python function was submitted for an AI security server, the service that gives allow or deny verdicts for Inference hooks (Claude Enterprise only). It inspects one `tool_use` block from a tool call frame, including `tool_info`, the object that says who runs or provides the tool.

```python
def is_allowed(block):
    info = block["tool_info"]
    if info["type"] not in ("platform", "application", "third_party", "client"):
        raise ValueError("unknown type")
    if info.get("tool_type", "").startswith("web_search"):
        return True
    if block["tool_name"] == "export" and info.get("toolset_name") == "crm":
        return False
    if "origin" not in info:
        return True
    return block["tool_name"] == "crm_search"
```

**The `raise`.** New `type` values might appear. Answer them with a verdict, and expect no other field beside an unrecognized type.

**The prefix test.** `tool_type` is the versioned type of an Anthropic-defined tool, found on every platform tool and some client tools. Compare it exactly, for example with `web_search_20250305`, without parsing out a name or date.

**The `and`.** A deny rule needing two matches misses the call when either value differs or is absent. `toolset_name` is on some tools only and isn't a stable identifier. Deny on any single match.

**The missing `origin` branch.** Only some third-party tools have `origin`, and its absence means unknown, not safe.

**The last line.** Another tool could also be named `crm_search`, and `type` is just as shareable. A server's address is confirmed only by `origin` with `verified_origin` equal to `true`, which happens only when Anthropic connects to that server itself. `false` says merely that the origin is unconfirmed.

**What's absent.** Nothing reads `input`. Tool names, input fields and `tool_info` values vary across products, conversations and time, so scan all of `input` for sensitive content, define an explicit verdict for unmatched calls, and log the names and `tool_info` values for regular review.